Exponential backoff for Compliance API server errors starts at 1 second and doubles up to 60 seconds. Use it for a 500 that lacks `x-should-retry: false` and for 502, 503, 504, and 529 responses. These 503s are excluded:

* A small set of local session 503s that depend on an organization's settings or encryption key rather than on load.
* A 503 with `error.details.error_code` of `deletion_not_run` that carries `x-should-retry: false`.
* A 503 whose code is `organization_data_location_unknown`.
* A Security posture 503, which can keep recurring for one organization.